**Checklist: what to record for each Claude request that replays thinking blocks**

On Claude models with preserved thinking (for example Claude Fable 5.2 or Claude Haiku 5.5), a `thinking` block stays valid only while the history before it is unchanged. This checklist covers logging for Messages API clients that send the beta header `thinking-binding-controls-2026-08-01`.

- [ ] **Store the outgoing `messages` array.** Reports locate a block by position in the array as sent, so a later copy of the conversation may not line up.
- [ ] **Keep all three fields of every `input_transformations` entry.** One entry stands for one block:
  `{"type": "thinking_dropped", "path": "messages.7.content.0", "reason": "prefix_binding_mismatch"}`
- [ ] **Let unknown values pass.** Later checks add new `type` and `reason` values, and a parser should ignore the ones it doesn't recognize.
- [ ] **When streaming, read `message_start`.** The array is on its `message` object. The final `message_delta` repeats it only when a server-side model fallback happened mid-stream.
- [ ] **Make the diagnosis header an optional column.** Some responses that report a drop, and some `error`-mode 400s, include `anthropic-thinking-prefix-mismatch`. Its `pattern` field hints at the shape of the edit, using the same words as the request-diff script `prefix_diff.py`, and `changed_validated` hints at the first changed path. The header is unpublished and may change or stop without notice, so nothing should require it.
- [ ] **Save the full 400 message** when `prefix_mismatch_behavior` is `"error"`. A layer with no access to headers gets the diagnosis there. The text usually closes by naming the first changed path: "Content that preceded this block when it was created is missing from this request, starting at `messages.2`."
- [ ] **Do not require that closing sentence.** Its wording depends on the kind of edit, and some messages omit it.